An office manager at an architecture practice keeps mail and spreadsheets in Microsoft's products, while the large drawings sit in Dropbox. She wants to know how much of this a single search can reach with the default setup.

The Enterprise Search plugin in anthropics/knowledge-work-plugins names Microsoft 365 as the included server, meaning the pre-configured MCP server that connects the tool, for three categories:

- Email (`~~email`): no other options are listed.
- Cloud storage (`~~cloud storage`): Dropbox is another option.
- Office suite (`~~office suite`): Google Workspace is another option.

Her email and office suite therefore match the included server. Dropbox is not pre-configured, so for the drawings she would connect a Dropbox MCP server under cloud storage. The plugin allows this because any MCP server in a category works.